**Cases where `CLAUDE_CODE_AUTO_MODE_MODEL` is bypassed as expected**

`CLAUDE_CODE_AUTO_MODE_MODEL` (Claude Code v2.1.302 or later) names the classifier model for auto mode, but two situations set it aside with nothing to fix. In the first, `/status` shows Auto mode server as Enabled, and the server checks your actions through server-side review; for actions that the server skips, other causes can still apply. In the second, the debug log reports an Anthropic-configured classifier model, and that model checks your actions.